Retry, or wait and then retry? For a failed Claude API stream in Python, the choice depends on what went wrong. If the connection was lost, the request calls for a retry, and the SDK signals that case with `anthropic.APIConnectionError`. If the caller was rate limited, a pause should come before the next attempt, and the SDK signals that case with `anthropic.RateLimitError`.

```python
try:
    with client.messages.stream(
        model="claude-opus-5-6",
        max_tokens=64000,
        messages=[{"role": "user", "content": "Hello"}]
    ) as stream:
        final_message = stream.get_final_message()
except anthropic.APIConnectionError:
    print("Lost the connection; retry.")
except anthropic.RateLimitError:
    print("Rate limited; wait before retrying.")
```